The support chatbot for a bike-share service is being evaluated with a model logged under a custom name, and the operations lead wants cost and speed shown with readable labels. So far the developer has been annotating exported numbers by hand.

Two optional entries in `_state.json`, the state and report config file of Claude Platform's hill-climbing workflow (`/claude-api hillclimb`, a loop that improves an app against a fixed eval), cover both needs:

```json
{ "perf_fields": [
    {"id": "cost_usd",  "label": "Cost",    "unit": "$"},
    {"id": "latency_s", "label": "Latency", "unit": "s"}
  ],
  "prices": { "my-custom-model": {"in": 2.0, "out": 8.0} } }
```

`prices` supplies input (`in`) and output (`out`) rates per model, keyed by model name. `perf_fields` gives each performance field a label and a unit, overriding what the report would infer from the data.